To find out when weekly usage will be refilled, a Claude Pro subscriber can open Settings > Usage, where the next reset time appears. That day and time are assigned to the account and repeat every week. Neither the subscription's start date nor the moment of first use shifts them, and the entire weekly allowance arrives with every cycle.